A 3D-print shop's order assistant unlocks the model file for manual editing as soon as its stop request comes back without an error. Now and then, the technician and the agent end up changing the same file at once.

The successful response only confirms queuing. In Claude Managed Agents (beta), the call that sends a `user.interrupt` event returns as soon as the events are queued, so the agent may still be working:

```python
client.beta.sessions.events.send(session.id, events=[{"type": "user.interrupt"}])
```

Until the agent applies the interrupt, the session stays `running`. The interrupt's `processed_at` timestamp, which is set when an event finishes processing, stays `null`, shown as `None` in this Python SDK code. Java and PHP spell the field `processedAt`; C# and Go spell it `ProcessedAt`.

The shop should hold the file lock past the return of the call. After the agent applies the interrupt, the `user.interrupt` event appears on the session's stream.